The Bronto connector lets Claude manage saved searches in Bronto, the observability data platform. Claude can create them, find existing ones and re-run them, with tags and custom visualizations. Useful views from an investigation can be saved for the user's team in four forms: timeseries, top-lists, tables or geomaps. The connector's tool list includes `create_saved_search`, `get_saved_searches` and `run_saved_search`.